The incident-response skill in Anthropic's Engineering plugin organizes its workflow into four phases, in this order: Triage, Communicate, Mitigate and Postmortem. Phase 1, Triage, has three tasks. Severity is assessed on a four-level scale from SEV1 to SEV4, the affected systems and users are identified, and roles are assigned. The roles that the skill names are IC, comms and responders.